Before her first push to a shared repository, Amara, a junior backend developer, notices that her Zoom App's client secret is typed directly into the server code. She needs a better place for it.

The Debugging Guide in the Zoom plugin for Claude keeps this configuration in a `.env` file, loaded with `dotenv`. The values below are the guide's placeholders:

```bash
# .env (never commit this file)
ZOOM_APP_CLIENT_ID=abc123
ZOOM_APP_CLIENT_SECRET=xyz789
ZOOM_APP_REDIRECT_URI=https://xxxxx.ngrok.io/auth
SESSION_SECRET=random-secret-string-here
ZOOM_HOST=https://zoom.us
```

The redirect URI is the URL of her ngrok HTTPS tunnel plus `/auth`. One line in the server makes the variables available:

```javascript
// server.js
require('dotenv').config();
// process.env.ZOOM_APP_CLIENT_ID is now available
```

Because the `.env` file must never be committed, Amara adds two lines to `.gitignore`:

```
.env
.env.local
```